**Fever Event Discovery: An Overview**

Fever Event Discovery is a listing in the Claude marketplace. A person who adds it to Claude can use it to discover and explore live entertainment experiences worldwide through Fever. Its tagline on the listing page reads "Discover live entertainment events worldwide," and the page offers an "Add to Claude" button for adding it.

The listing describes the search function in terms of four ways to look for an event: by city, by date, by location, or by keyword. These searches reach across several kinds of live entertainment. The listing names concerts, shows, festivals and immersive experiences, and adds "and more," so those four categories are examples and the list is open-ended.

In the Claude marketplace, a listing can name the tools it provides, meaning the individual functions that become available once it is added. Fever Event Discovery names two of them:

- `search_cities`
- `search_events`

City and date are among the search criteria the listing gives, and events are what the search returns. The listing shows only the names of these two tools and gives no parameters or further description for either one.

Taken together, the listing presents Fever Event Discovery as a way to reach Fever's live events from inside Claude, with searching handled through those two named tools.